**What the vendor-ai-review skill is for**

Anthropic's GitHub repository anthropics/claude-for-legal contains a plugin called ai-governance-legal, and one of its skills is vendor-ai-review. The skill reads a vendor's AI terms, whether an agreement, an addendum or the AI provisions of terms of service, and measures them against the governance positions of the team using it. It flags training on data, liability, model changes and consistency with the team's AI policy.

The skill explains its purpose by contrast with the plugin's cold-start interview, the setup conversation that builds the team's practice profile. That interview captures what the team wants. The vendor review checks what the team agreed to and flags the gaps between the two.

Its point of view is fixed. The team is always the deployer or buyer examining the vendor's terms. A review of a DPA, the agreement that governs data protection obligations, raises a controller/processor question, but in a vendor AI review, in the skill's words, "there's no flip."

What changes from one review to the next is the input, which the skill sorts into four forms. A standalone AI agreement or AI addendum is the most structured. Universal terms of service may carry embedded AI provisions, which are often buried. An acceptable use policy is the third form. The fourth combines a master agreement, a DPA and an AI addendum, and the skill calls it common for serious enterprise AI vendors.

Where a DPA is already in place, the skill treats its own review as a complement and not a substitute. The DPA covers data protection obligations and the AI terms cover model-specific rights and risks, so the skill says both need to be reviewed.